The public Explore page at claude.ai/explore can be browsed without logging in. It shows artifacts, which are things such as dashboards or calculators made by describing them to Claude. A visitor who gets an idea from one can choose "Make your own" and describe what they would change. That step requires a Claude account, but it doesn't require coding. The public page isn't available in the EU or UK.